A support engineer wants a link on the team wiki that opens Claude Code with a pre-filled prompt for bug triage. His prompt has two lines, but an earlier attempt with a line break was refused, so he squeezed everything into one long sentence.

That workaround became unnecessary with Claude Code 2.1.91 on April 2, 2026. The release added multi-line prompts to `claude-cli://open?q=` deep links, which carry the prompt in the `q` part of the link. A newline is written in encoded form as `%0A`, and such links were no longer rejected:

```
claude-cli://open?q=Triage%0AReproduce
```

This link holds "Triage" on the first line and "Reproduce" on the second. Colleagues need 2.1.91 or later, since the encoded newline was rejected before that version.